Copying addresses from a vendor's setup email, Mei-Ling, an analyst who looks after her newsroom's agent, ends up with full web links, one address with a port number and one IPv6 address. She wants to list them as the destinations for a stored secret.

The list is `allowed_hosts`, under `auth.environment_variable.networking.limited` in the Anthropic Terraform provider's `anthropic_beta_vault_credential` resource. It names the destination hosts of the outbound requests that the credential's secret is substituted into, and it can have up to 16 entries. Each entry is a bare hostname, an IPv4 address or a `*.` wildcard:

```terraform
limited = {
  allowed_hosts = ["api.example.com", "192.0.2.1", "*.example.com"]
}
```

URLs, ports, paths and IPv6 addresses aren't accepted. Mei-Ling trims each link down to its hostname, drops the port number and leaves the IPv6 address off the list.